"Can view" and "Can edit" are the two permission levels for a shared Claude project on Team and Enterprise plans. "Can view" lets a member see the project's contents, knowledge, and instructions and chat within the project, without being able to edit it. "Can edit" lets a member modify the project's instructions and knowledge, update member settings, and actively contribute to the project.